While building an internal dashboard of what is in force for each Claude organization at his publishing group, Daniel needs to define the shape his parser should expect. He is calling `GET /v1/compliance/organizations/{organization_id}/settings` in Anthropic's Compliance API, which returns an organization's effective settings, meaning the state enforced after all policies are applied. The example 200 response is one JSON object with four top-level fields:

- `api_keys`: the Compliance API keys configured for the organization hierarchy, ordered by creation time ascending
- `organization_id`: the organization's identifier
- `settings`: the array of settings currently in force
- `type`: the string `"effective_organization_settings"`

Daniel maps those four names into his data model. His code also handles a 404, which the endpoint returns for unknown organizations and for organizations outside the API key's hierarchy.